# Glossary for the orchestration mode example (Claude API, Python)

The terms below describe Anthropic's single-file example, which runs `claude-opus-5-6`.

**Orchestration mode.** A session-level switch assembled from an effort level, reminders and a tool description. It is not an API parameter.

**Mode reminder.** Text telling the model that the mode has started, is still active or has ended. Reminders are sent as mid-conversation system messages, which are available on certain models and platforms:

```python
due.append({"role": "system", "content": MODE_ENTER})
```

Here `due` is the list of system messages owed on the current turn, and `MODE_ENTER` is the full mode text.

**Standing consent.** A statement in the orchestration tool's description that, while the mode is on, the model should write and run a workflow for each substantive task without asking first.

**Bash tool.** The Anthropic-defined tool for shell commands. The example executes it locally and provides no sandbox.

**Fan-out.** Running several subagents in parallel. Each one can execute model-written bash commands on the host with no isolation, so launch the script only in a directory and environment you are comfortable exposing, and add sandboxing before going past local experimentation.

**Verification wave.** A second set of subagents that tries to refute the first set's results.

**Journal.** The record of subagent work, kept by the example in a local JSON file.

**Durable journaling.** The typical production replacement for that file: a store that persists through process restarts and tolerates concurrent writers on different machines.

**Execution substrate.** The machinery around the patterns, and the only part that changes on the way to production. It typically gains sandboxed orchestration scripts, durable journaling and budget enforcement. Mode reminders, standing consent, journaling and the verification wave need no modification.